Chat and Cowork unified is turned on for a whole Claude Enterprise organization by someone signed in as an Owner or Primary Owner. Doing so enables the new unified Claude experience for members with the User, Admin, Owner or Primary Owner role. Members on a custom role get it only if that role also includes Chat and Cowork unified. Anyone who doesn't see the new experience right away should refresh the Claude app.